**Code review: a Claude API agent loop suspected of defeating prompt caching (Python)**

*Author's note on the pull request:* "Prompt caching seems to do nothing for our agent. This function runs before every Claude API call. Is it involved?"

```python
def prepare_next_call(messages, tools, new_turn):
    messages = messages[-20:]      # keep recent history only
    tools = list(reversed(tools))  # vary the order
    messages.append(new_turn)
    return messages, tools
```

*Reviewer:* When caching appears broken in a loop, there are two things to read the code for.

1. **Is a cache breakpoint set?** This function doesn't build the request, so I can't tell from the diff. Please point me to the code that does.
2. **Does anything edit, trim or reorder earlier messages, `system` or `tools` between calls?** Yes, in two places. The slice `messages[-20:]` trims earlier messages once the history exceeds twenty entries, and `reversed(tools)` changes the tool order on each call. The `append` only adds a new turn, so it isn't a finding. I also need to see whether `system` is rewritten anywhere between calls.

Since this loop does change earlier content, the follow-up is the `/claude-api preserved-thinking-migration` subcommand. Had the loop left earlier turns, `system` and `tools` untouched, I would have reported that and not suggested the subcommand.

*Author:* Can `/claude-api latency-optimize` just time a fixed version for us?

*Reviewer:* It can once someone approves the spend. That workflow proceeds on a stated default for most open decisions, but its default for money is always "nothing billed". Reading this loop involves no billed run. Timing runs do spend API money, so they wait for a yes, with a price worked out from our answers about restrictions such as the cost limit per task.